An IT administrator inherited a spreadsheet of Anthropic identifiers with the column headers deleted. He needs to rename one of the rules that let outside systems sign in, and he cannot tell which value belongs in the request URL.

The object he is editing is a federation rule, which binds an external OIDC identity to Anthropic. He changes it with the Claude API's beta Update Federation Rule endpoint, `POST /v1/organizations/federation_rules/{federation_rule_id}`. In that endpoint's example response, the rule's `id` starts with `fdrl_`:

```json
{
  "id": "fdrl_01SDCCSbTxrXDpWc1phhtcfK",
  "type": "federation_rule"
}
```

The `fdrl_` values are therefore his candidates for `federation_rule_id`. In the same example, a value starting with `svac_` is the target service account's ID, not the rule's. The call needs an OAuth access token with the `org:admin` scope and rejects Admin API keys. A new `name` that duplicates another in the organization returns 409.